**Which memory tool fits the job? A guide for Claude Managed Agents**

Memory stores give Claude Managed Agents files that outlast a session. They are in public beta, so the API may change before general availability. Method names below come from the Anthropic Python SDK.

**You want the agent to remember individual users.** Create a store for each customer, attach it through `resources` whenever that customer starts a session, let Claude read and write under `/mnt/memory/`, and inspect the results from your application through the Memory API. A mapping from your own user IDs to memory store IDs tells you which store to attach.

**You want all sessions to know the same brand facts.** Put current promotions, sizing guidance and stock notes in one shared store and attach it read-only, next to the customer's read-write store. This pairing of personal and shared stores is a common pattern.

**You want the agent to know what each store is for.** Set `instructions` on the store's entry in `resources`. The string is specific to that entry, so different stores can be described differently. In this example `catalog` is the shared store:

```python
{
    "type": "memory_store",
    "memory_store_id": catalog.id,
    "access": "read_only",
    "instructions": "Brand-wide product guidance. Consult before recommending items.",
}
```

**You want to see how a store changed over time.** Call `client.beta.memory_stores.memory_versions.list(...)`, which lets you review the store's version history.

**You found a mistake in something the agent saved.** Call `client.beta.memory_stores.memories.update(...)` to correct that file.